`PreSkillShellCommand` hooks in Claude Code (v2.1.332 or later) have one power over an injected command, a shell command that runs while a skill loads: they can block it. Approving or editing the command is not possible. Exiting 0 without a decision lets the command proceed, and so does `permissionDecision: "allow"`, unless a different hook blocks it. Responses with `permissionDecision: "ask"`, `permissionDecision: "defer"`, or any `updatedInput` are handled exactly like `"deny"`, so the command is blocked.